**A note to a new teammate on rebuilding the first request after compaction**

Welcome aboard. Our design-feedback tool uses on-demand compaction on the Claude Messages API, a beta behind the `compact-2026-09-04` header. We send `compaction`, receive a signed `compaction` block with a summary, and put it first in `messages` in place of the old turns. Most of our bugs come from what we forget to put back.

Start with attachments. Users upload mockups early, and those images vanish when the block replaces their messages. So do documents, `container_upload` blocks and fetched URLs. If the next turn still needs one, upload it again or restate it.

Next, mid-conversation system messages. A `role: "system"` message inside the summarized range is summarized like everything else, and its instruction stops applying. A per-message effort level that it set lapses too. Until a later message sets a level, turns use the request's top-level `output_config.effort`, or the model's default when we leave that out.

To restore either, send a fresh system message directly after the next new user turn. With `compaction_block` holding the block as returned, the order in Python is:

```python
new_user_turn = {"role": "user", "content": "Now review the checkout screen."}
restated = {"role": "system", "content": "Give feedback as a numbered list."}
# messages order: the compaction block first, then new_user_turn, then restated
```

Leave `restated` in the history on every request from then on.

One last item is caching. Adding `cache_control` to the `compaction` block sets a prompt caching breakpoint after the summary.